Host/co-host status or a recording token is what a Meeting SDK bot must have to start raw recording in a Zoom meeting, according to the partner-built Zoom plugin for Claude. Its Linux transcription bot guide prints that requirement and stops before `StartRawRecording()` is reached:

```cpp
std::cerr << "Need: host/co-host OR recording token" << std::endl;
return;
```

These lines run whenever `SDKERR_SUCCESS` is not the value returned by the recording controller's `CanStartRawRecording()`.